**Q: Am I right that the letters from Anthropic's Prior Authorization Review skill are meant for people outside the payer, and aren't just internal notes?**

That's right. The skill's Decision & Notification subskill, in the anthropics/healthcare GitHub repository, tells Claude to write notification letters of professional quality, and it gives the reason: "These go to providers and members." The letter is saved as `outputs/notification_letter.txt` or `.pdf`.

Each letter is still generated as a draft. The subskill requires a disclaimer at the top of every notification letter, before any other content, that begins "⚠️ AI-ASSISTED DRAFT - REVIEW REQUIRED" and states that all decisions require human clinical review before finalization.